On a whiteboard, the developer of a home-renovation cost estimator has drawn 30 trade specialists (tiling, roofing, wiring and so on), a few foremen who direct them, and about 40 helpers alive at once. Before building this, the plan has to be checked against the hard limits of multiagent sessions in Claude Managed Agents (beta header `managed-agents-2026-04-01`). In these sessions, a coordinator agent delegates to the agents on its roster, and each one runs in its own thread.

- **Roster:** up to 20 entries, with `{"type": "self"}`, the coordinator itself, listed at most once.
- **Depth:** one level of delegation, so a roster member must not have its own `multiagent` field.
- **Threads:** at most 25 child threads per session, idle ones included.

The drawing breaks all three. The developer merges the trades into 20 or fewer agents, drops the foremen, and archives finished threads whenever the session needs more than 25.